**`workflow_run.status_ended` is usually followed by an agent turn**

`workflow_run.status_ended` closes a dynamic workflow run (work the agent spreads over many threads) in Claude Managed Agents, a beta feature. The event usually isn't followed straight away by an idle session. The agent receives an ending notice about the run and takes a turn on it, and the session usually stays `running` through that turn. The sequence has exceptions: an idle with `requires_action` or `retries_exhausted` can arrive first, and either an interrupt or the session's budget can hold the notice back.